"Startup Builds: Getting Started with Loops" is an Anthropic webinar that can be watched on demand on claude.com. Its subject is loops in Claude Code, and its featured speaker is Mark Nowicki, who works on Anthropic's Applied AI team. The webinar's description presents it as a live session in which Nowicki runs through the loop types in Claude Code and shows how to build a working loop live.